**`client.organization().rbac_groups()`: create and list**

`client.organization().rbac_groups()` is the Anthropic Rust SDK resource for an organization's RBAC (role-based access control) groups. Two of its methods use the collection path `/v1/organizations/rbac_groups`. `create(RbacGroupCreateParams)` sends a `POST` and returns an `RbacGroup` when awaited. `list(RbacGroupListParams)` sends a `GET` and returns `Page<RbacGroup>`.

```rust
// create_params: RbacGroupCreateParams
client.organization().rbac_groups().create(create_params).await;

// list_params: RbacGroupListParams
client.organization().rbac_groups().list(list_params).await;
```